**`starting_date` and rollup mode on List User Activity**

`starting_date` is the inclusive start of a date range on the Claude API's List User Activity endpoint (Claude Enterprise, `read:analytics` key). It takes a UTC YYYY-MM-DD date no earlier than 2026-01-01 and cannot accompany `date`. Setting it enables rollup mode: one row per entity, aggregated over the whole range. Addable counters are summed across days. A distinct count is never summed where that could double-count; it is recomputed exactly, approximate with typical error under 2%, null, or, for creation-event counts, an exact per-day sum. Each field's description says which.

```http
GET /v1/organizations/analytics/users?starting_date=2026-02-01
```